"Deny everything, then open a few sites" is how a network engineer at a paper mill has always written firewall policy, so her first draft for Claude is a catch-all refusal. The Claude Tag API, in beta for Claude Enterprise organizations only, has a host value `*` that matches every host, but a block entry can't use it.

A domain entry may use `*` only when it is an allow entry and lists no other host. This shape fits the rule:

```json
{"match": {"hosts": ["*"]}, "action": {"type": "allow"}}
```

A `hosts` list of `["*", "example.com"]` doesn't fit it, even with an allow action. For the mill, block entries have to name exact hosts or subdomain wildcards such as `*.example.com`. In an environment that Anthropic hosts, a request that nothing matches, to a host that no allow entry limits by method or path, goes through only if the environment's network access setting allows it.